Halfway through loading two dozen product-line names as labels for Claude projects, Anders sees one request return `503`. He can't tell whether the name was saved, and he starts sketching a ledger to avoid sending anything twice.

He doesn't need it. With the Add Project Tag Value endpoint of the Claude Admin API (beta, for eligible Claude Enterprise organizations), a write that returns `503` may have applied, and retrying it is safe. Anders shouldn't read the `503` as proof of failure, and he can simply send the identical request again.

If the first attempt did land, the value is already on the project tag key's list, and the endpoint returns an existing value unchanged. The comparison is exact and case-sensitive, so the retry should carry precisely the same `value` text to `POST /v1/organizations/apps/project_tag_keys/{project_tag_key_id}/values`, along with the `anthropic-beta: ce-project-tags-2026-10-09` header.